Claude Code learns the format of an attached MCP resource from a standard label that the server provides. For an agenda written in Markdown, that label is `text/markdown`. Such a label is called a MIME type. Developers using version 2 of the MCP Python SDK declare it next to the resource's address, as in `@mcp.resource("agenda://spring-workshop", mime_type="text/markdown")`, where the argument carrying it is `mime_type`.